**Each Zoom webhook arrives once, so my Rivet event handler doesn't need to guard against repeats, right? I was also going to hold OAuth tokens in memory.**

Neither plan fits the guidance in the Rivet SDK preflight runbook, which ships in the partner-built Zoom plugin in Anthropic's `anthropics/knowledge-work-plugins` repository.

The runbook says to keep idempotency in event handlers because of retries and duplicates. An idempotent handler produces the same result when it processes the same event a second time, so a repeated event does no extra work.

For long-lived integrations built on `@zoom/rivet`, the runbook also says to persist OAuth tokens and state.